**A loop that sits silent after an idle**

A client following dynamic workflow runs in Claude Managed Agents (beta) receives `session.status_idle` and neither exits nor proceeds. That is by design: the basic loop stops only for `end_turn` with no run open and waits through every other idle. Such idles cannot show whether the agent has read the ending notice sent after a run. The stop reasons in question are `requires_action`, `budget_reached` and `retries_exhausted`, and the last two need handling that the developer writes.